A subway-navigation app wants Claude to have the transit map in view, so its TypeScript code tucks the picture into the message that carries the standing instructions. With `@anthropic-ai/sdk` 1.0.0, that line fails to compile.

In the Anthropic TypeScript SDK v1, each role has its own message type, and the system type is narrower than the user and assistant types. Its `content` is a string or text blocks, plus `tool_addition` and `tool_removal` blocks in `beta`. An image block isn't among them, so the map has to come out of the system message.

The beta system type differs further. It alone has `clear_at` and `output_config`, and its `content` is optional, so a `BetaMessageParam`'s `content` can be `undefined`. A safe read looks like this:

```typescript
const types = Array.isArray(message.content) ? message.content.map((block) => block.type) : [];
```